To share a multi-file React app as an artifact in a Claude conversation, its JavaScript, CSS and dependencies can be inlined into one self-contained file called `bundle.html`. An `index.html` has to be present in the project's root directory before this can be done. The command that produces the file is:

```bash
bash scripts/bundle-artifact.sh
```

This script comes with web-artifacts-builder, a skill from Anthropic's anthropics/skills GitHub repository.